`messages` carries the full conversation history in each Claude Messages API request, because the API is stateless by default. Continuing a conversation adds two entries to it. The first is an `assistant` message that holds the previous response's `content` array, unchanged. The second is the next `user` message. During tool use, the `thinking` and `tool_use` blocks in that array must go back exactly as they came.

```json
"messages": [
  {"role": "user", "content": "Hello, Claude"},
  {"role": "assistant", "content": [{"type": "text", "text": "Hello!"}]},
  {"role": "user", "content": "Can you describe LLMs to me?"}
]
```